To keep answers short, an antiques appraisal app tacks a reminder to be brief onto every message that carries function output back to Claude. One Claude API response asked for a record from the shop's own sales database while a web search was still pending. The app's reply, with the record followed by the reminder, drew the error `was found without a corresponding ... block`.

The response had stopped with `stop_reason` `tool_use`, and its `server_tool_use` block had no result block, so the server tool was still waiting to run. Content placed after the `tool_result` blocks keeps it from running. Send a user message made up only of `tool_result` blocks, one for each client `tool_use` block, and leave the reminder out. One check comes first: if the error says the tool is missing from the request, resend the same `tools` array.